**Pairing `output_config.effort` with `thinking`**

`output_config.effort` accepts a level only if the model allows it in combination with the `thinking` setting that the request carries. With some `thinking` settings, the Claude API rejects the top effort levels with a 400. Before an effort sweep (a replay of sample requests at several levels), the levels are therefore chosen against the model's full thinking and effort rules and the `thinking` value the code really sends. The model's list of effort levels alone is insufficient.